**How do I decide which Claude models in my router may have their own tool list?**

Go pair by pair and ask whether one model runs the prefix check on the other's thinking blocks. That check confirms the conversation before a block is unchanged, and it covers `system` and `tools`. If one model checks the other's blocks, as Claude Opus 5.5 does with Claude Sonnet 5.5's, both must receive identical `system` and `tools` on the Claude API. A per-model prompt or tool set breaks the check even when each one is fixed and never re-rendered. Any other model in the route can keep its own `system` and `tools`, provided they stay unchanged across that model's turns.